**DirectoryAdded matcher and input**

The `DirectoryAdded` hook in Claude Code uses its matcher to filter on how a working directory was added mid-session: `slash_command` matches `/add-dir`, and `register_repo_root` matches the SDK control request of that name. Beyond the common input fields, the hook receives `directory`, the absolute path that was added, and `source`, either `"slash_command"` or `"register_repo_root"`.

```json
{
  "session_id": "abc123",
  "transcript_path": "/Users/.../.claude/projects/.../transcript.jsonl",
  "cwd": "/Users/my-project",
  "hook_event_name": "DirectoryAdded",
  "directory": "/Users/my-other-repo",
  "source": "slash_command"
}
```